**Worked example: an unattended Claude Code 2.1.281 job on a self-hosted runner**

Suppose a team launches Claude Code on a self-hosted runner through a wrapper script, gives it a large system prompt, and leaves it in auto mode with nobody watching. Auto mode uses a permission classifier, and in this example its review runs server-side.

**Launch.** The runner passes the system prompt to Claude Code as a private file. Before 2.1.281 it travelled as command-line text, and large prompts could fail the launch. The team's wrapper appends `--append-system-prompt`, so it must switch to `--append-system-prompt-file`. A wrapper that appended `--system-prompt` would need `--system-prompt-file`, and a `command` hook that appends either flag falls under the same rule.

**Inspecting the project.** Claude issues a read-only shell command. Because the review is server-side, version 2.1.281 makes that command wait for the review too. Sandboxed shell commands are treated the same way, and either kind is blocked when the review flags it.

**Cleaning up.** Claude then attempts a removal that triggers the dangerous `rm` prompt. Nobody answers. After 2 minutes Claude Code denies the command with a rewrite hint, and the session keeps going. The prompt would time out in the same way under `--dangerously-skip-permissions`.

**Variation.** A team that does not want the timed denial can turn it off with an environment variable:

```bash
CLAUDE_CODE_DISABLE_DANGEROUS_RM_TIMEOUT=1
```